**No flag on the `ant` worker changes sync timing**

*I've been hunting for a way to make my `ant` CLI worker sync memory stores every 5 seconds. Which flag am I missing?*

You aren't missing one. In self-hosted sandboxes for Claude Managed Agents (beta), the `ant` CLI worker always uses the default memory behavior: a 15-second sync interval with deletions enabled. The two memory settings are options of `EnvironmentWorker`, the worker class in the Python, TypeScript, and Go SDKs. In Python they are `memory_sync_interval`, the shortest gap between syncs, and `memory_sync_deletions`, which decides whether local deletions reach the store. Pass them at the point where you construct the worker, whether that is an always-on process or a webhook handler. A 5-second interval therefore means switching to an SDK worker.